The data access layers in the Zoom plugin's Zoom Apps security guide (anthropics/knowledge-work-plugins) are three routes by which a Zoom App reaches data:

| Layer | Access | Authorization | Risk |
|---|---|---|---|
| SDK (contextual) | Meeting context, user info, UI controls | `config()` capabilities | Low, scoped to current context |
| REST API (server-side) | Full Zoom API (users, meetings, recordings) | OAuth access tokens | Medium, broader data access |
| `X-Zoom-App-Context` | User identity, meeting info | Client secret decryption | Low, read-only identity |